Dropped webhook messages are the consequence Anthropic warns of when a signature-checking receiver is left unchanged after the move to the latest version of Claude Security. Two things differ for these webhooks after the move: the signing secret and the format of the signature. Slack webhooks are the exception. For every other Claude Security webhook, the November 23, 2026 changelog entry says to update any receiver that verifies signatures.